**ClaudeModel constants**

`ClaudeModel` is the type of model identifiers in `ClaudeForFoundationModels`, Anthropic's beta Swift package for Apple's Foundation Models framework (OS 27 betas). Its compiled-in constants mirror API model IDs, so `.opus5_5` is `claude-opus-5-5`, and every constant carries that model's capabilities. A constant goes into the `name:` parameter, where `auth` below stands for your credential:

```swift
ClaudeLanguageModel(name: .opus5_5, auth: auth)
```

New models ship as new constants in package releases. For an ID that isn't compiled in yet, you construct a `ClaudeModel` with explicit capabilities.